Request logs for a movie-subtitle translation tool show the entire film script uploading on every single turn, even though the tool was built to send only new lines. Each follow-up gets a 404, the history is resent, and the next follow-up fails too.

The tool uses the SDK thread helper for message threads, a Claude API beta (header `message-threads-2026-08-12`). A 404 right after a replay can mean the API is unable to store this conversation, for instance because it is very large. Send it without the `thread` field.

The helper does so when created with `unsupported_request_behavior` set to `continue_unthreaded`, and otherwise it replays each turn. The option is `unsupportedRequestBehavior` in TypeScript, Java and PHP, and `UnsupportedRequestBehavior` in Go and C#. The value is `:continue_unthreaded` in Ruby, `CONTINUE_UNTHREADED` in Java, `ContinueUnthreaded` in C# and `BetaMessageThreadUnsupportedRequestBehaviorContinueUnthreaded` in Go.